**What's bundled in Google Tag Manager by Markifact?**

Three components come with this Claude plugin: one connector and two skills. The connector is named Markifact, and it connects to `api.markifact.com`. The first skill, `getting-started`, is for onboarding or guidance on the plugin's workflow. The second, `google-tag-manager`, is for working with Google Tag Manager (GTM) through Markifact, on tasks such as container audits and reviews of tags, triggers and variables. All three appear under "What's included" on the plugin's listing in the claude.com marketplace.